**Per-block TTL in Claude API prompt caching**

Per-block TTL means giving different prompt blocks different cache lifetimes, such as 1 hour for one block and 5 minutes for another. On the Claude API it requires explicit `cache_control` markers on content blocks. An ordering rule applies: entries with the longer TTL must appear before entries with the shorter one, so a 1-hour entry has to come ahead of any 5-minute entries. The second marker below uses the 5-minute default.

```json
"system": [
  {"type": "text", "text": "<long-lived reference text>", "cache_control": {"type": "ephemeral", "ttl": "1h"}},
  {"type": "text", "text": "<short-lived context>", "cache_control": {"type": "ephemeral"}}
]
```